Dmitri ported a voicemail tool from TypeScript to Python. Before the port, Claude's replies mentioned a file path for each recording. Now the recordings seem to vanish from the tool result, and a warning shows up in his logs.

The Claude Agent SDK handles `audio` blocks, one of the block types allowed in a custom tool's `content` array, differently in each language:

- **TypeScript:** the SDK writes the audio to disk, and Claude receives a text block containing the saved file path.
- **Python:** the SDK removes audio blocks from the tool result and logs a warning.

What Dmitri sees is the expected Python behavior. If he needs the SDK to save each clip and pass its path to Claude, the handler belongs in TypeScript. Even there, what reaches Claude is the path as text.